Finding out who made a Claude API key is possible for keys whose creator was recorded: the API gives that actor's `id` along with a `type`, either `"user"` or `"service_account"`. Legacy keys, workload-identity-federated keys and system-created keys may have no recorded creator, and in that case the value is `null`. This information lives in `created_by`, a field of the `BetaAPIKey` object that the beta Disable API Key endpoint returns.